**Briefing for training managers: Skilljar, Claude Academy and company programs**

Anthropic's old course site, anthropic.skilljar.com, closes in early December, and Claude Academy (academy.claude.com) is Anthropic's home for learning. What your program has to do depends on which site your people use.

| Where your learners study | Effect of the shutdown |
|---|---|
| anthropic-partners.skilljar.com, the training site for companies in Anthropic's partner program | The shutdown doesn't affect this site. |
| anthropic.skilljar.com, set up by your company | Each learner imports their own history into Claude Academy before the site closes. |

Learners in the second group should also check with whoever runs the training program about anything else the company arranged on the old site, so expect those questions to reach you.

Tell learners to import while signed in with your company's Claude organization. Org reports, Academy's report on your members' courses, omits a course first added on a personal Claude account until the learner moves it to your organization, after which it shows with its original dates. A course first added in a different organization doesn't appear even if the learner finishes it after joining yours.

Copying the material onto your own systems is not a way to replace the old site. Anthropic neither licenses Claude Academy content nor supplies courses for internal hosting, and because of the number of requests it isn't taking on content partnerships right now. Linking is allowed: point your own site or learning platform at the Claude Academy courses you want people to take.